Dividing the HubSpot weighted pipeline by the monthly revenue target gives pipeline coverage. Sorting open QuickBooks invoices into 0–30, 31–60 and 61+ days past the due date gives AR (accounts receivable) aging. Setting this month's QuickBooks revenue against last month's, or a 7-day PayPal/Square figure against the 7 days before it, gives revenue trend. These three calculations make up Step 2 of the business-pulse skill in Anthropic's small-business plugin.